A team's configured footprint may name only GDPR / CCPA while its saved outputs involve protected health information (PHI), nonpublic personal information (NPI) or student data. That footprint-versus-practice mismatch is supposed to be surfaced before the sweep goes any further. The user is then asked two things: whether GLBA, HIPAA, FERPA or COPPA should be added to the footprint, and whether a sectoral notice exists to diff against. Claude is given this instruction by policy-monitor, a skill in the privacy-legal plugin of Anthropic's claude-for-legal GitHub repository.